Rafael, an account manager, avoids switching his desktop app to his claude.ai login because he expects to sign in to every work connector again afterward.

His laptop runs Claude Desktop on third-party (3P), the mode that uses his company's inference provider, and IT configures it through MDM (mobile device management). On a device configured by MDM, a local file, or a bootstrap server, and without the migration to Claude Enterprise turned on, switching modes leaves connector sign-ins made outside **Code** in place and doesn't revoke them.

While Rafael is in standard Claude Desktop, the app doesn't use those sign-ins. When he switches back, Claude Desktop on 3P uses them again. Administrators should note the other side of this behavior: changing modes is no way to end a user's connector access, because the switch revokes nothing.